**What a repeated `get_test_data` call produced**

`get_test_data`, the generation helper in the Claude Cookbook Python recipe "Generate synthetic test data for your prompt template", was called again with unchanged planning text (Claude's plan for the data) and the first test case supplied as an example. With the model set to `claude-sonnet-5-5`, the second case still concerned the fictional Acme Corporation and kept the sectioned Q&A format. Its policy knowledge base differed, for instance a 45-day return window instead of 30 days, and the customer asked about Acme Anvil Boots rather than Acme Rocket Skates.

```python
result = get_test_data(prompt_template, USER_EXAMPLES, planning_text)
```